Samira builds tools for a multilingual conference organizer and wants her Linux bot to pick up speech turned into text during sessions. She starts from the Zoom plugin's "Session Join Pattern" example for the Zoom Video SDK and searches `BotDelegate.h` for the right hooks. The class `BotDelegate`, which overrides the `IZoomVideoSDKDelegate` callback interface, lists five live transcription callbacks, all as empty stubs:

```cpp
virtual void onLiveTranscriptionStatus(ZoomVideoSDKLiveTranscriptionStatus) override {}
virtual void onLiveTranscriptionMsgReceived(const zchar_t*, IZoomVideoSDKUser*, 
                                           ZoomVideoSDKLiveTranscriptionOperationType) override {}
virtual void onLiveTranscriptionMsgInfoReceived(ILiveTranscriptionMessageInfo*) override {}
virtual void onLiveTranscriptionMsgError(ILiveTranscriptionLanguage*, 
                                        ILiveTranscriptionLanguage*) override {}
virtual void onOriginalLanguageMsgReceived(ILiveTranscriptionMessageInfo*) override {}
```

Four names begin with `onLiveTranscription`; the fifth, `onOriginalLanguageMsgReceived`, does not, and a search for that prefix misses it. It takes the same `ILiveTranscriptionMessageInfo*` argument as `onLiveTranscriptionMsgInfoReceived`. The stubs exist because the example treats these callbacks as required, and Samira adds her handling inside them.